Open, Mitigated, Accepted and Closed are the four values available for recording where a risk stands in Anthropic's Operations plugin. They are separate from the Risk Level scale of Critical, High, Medium and Low, which rates severity. The four values belong to the Status field of the risk register, the per-risk record format defined by the plugin's risk-assessment skill in the anthropics/knowledge-work-plugins repository.